When the API stops accepting a beta value that a Slack workspace resource sends, the Anthropic Terraform provider's documented remedy is to fix the list and then run `terraform apply -refresh=false`. The `anthropic-beta` header for that resource draws on three places: `experimental-claude-tag-2026-10-21` goes out every time, the provider's `betas` are added, and so is the resource's own list of strings. Editing that list alone results in an in-place update. The list is the optional `betas` argument of `anthropic_beta_claude_tag_slack_workspace`.